Endpoint-managed settings in Claude Code are deployed to devices through OS policies or managed settings files, and they don't reach cloud sessions in Anthropic-hosted environments. An organization whose developers run cloud sessions should therefore also configure server-managed settings, which come from Anthropic's servers on Claude for Teams and Claude for Enterprise plans. Self-hosted environments differ: their sessions also read the managed settings file in the runner image, and settings precedence decides when that file applies.